**I've got the Linked billing button rendering nicely, so I figure that's the only thing users ever look at. Correct?**

No. The button is one piece, and Linked billing in Claude Platform OAuth puts more in front of your customers: they see an approval page, and they get emails. Learn what both look like, because you need that knowledge to support people. A customer who writes "I got an email about this" or "what is this approval page?" is asking about a part of Linked billing.

Keep your notes on the page and the emails easy to revise. Claude Platform OAuth is a Beta Service, so it can change during the beta, and it might not be suitable for production use.